# Briefing: What crm-autopilot May Change in a Salesforce Org

**Subject.** The limits on Contact and Opportunity writes in `crm-autopilot`, a skill in Anthropic's small-business plugin (GitHub repository anthropics/knowledge-work-plugins).

**Scope.** The skill's reference file, `salesforce-fields.md`, names the objects and fields in play, and whatever it does not list is left alone. Its names are drawn from standard-object API names and from Salesforce's published tool contract for Headless 360, the server the skill connects through. If that server's `discover` tool returns an operation name that differs, the returned name is the truth.

**Mechanism.** Reads go through the `dispatch_readonly` tool. The `dispatch` tool is used only for the single write the owner has approved, and it acts as the signed-in user with that user's access. There is no delete operation.

**Contacts.** Four fields can be written: `Email`, `FirstName`, `LastName` and `AccountId`. `Email` identifies the record for lookup and dedupe and is always set on creation. Names come from the email signature or calendar invite. Because Salesforce demands a `LastName`, the skill tells Claude to ask the owner when it is unknown instead of making one up. `AccountId` is filled only when an existing Account unambiguously matches the email domain; in other cases it stays blank and Claude says so. `OwnerId`, `LeadSource` and custom fields remain with the user.

**Opportunities.** Writes are confined to the cleanup path and need approval. `NextStep` is proposed from the extracted next step, and `CloseDate` is proposed when the evidence names a date. `StageName` and `Amount` are flagged and deferred, never written; stage drives the forecast the owner reports to others. The skill never closes an Opportunity and never creates one unprompted.